Reading the thinking content of a Claude API reply in Rust means going through the reply block by block. With the beta Anthropic Rust SDK, iterate over `&message.content` and match each `ContentBlock` variant of interest, ignoring the others with a wildcard arm. If only the reply's text is wanted, the loop is unnecessary, since `message.text()` returns it.

```rust
for block in &message.content {
    match block {
        ContentBlock::Text(block) => println!("{}", block.text),
        ContentBlock::Thinking(block) => println!("Thinking: {}", block.thinking),
        _ => {}
    }
}
```